**We run a customer-facing app on the Claude API. Can our internal security team use CVP without it touching that traffic?**

Yes, in Claude Console you can separate the two. The Cyber Verification Program (CVP) applies only to the workspaces you assign it to. Assign it to a workspace used purely for internal work, and run customer traffic through a different workspace that has no CVP.

The Default workspace can't receive CVP, so your security team needs another workspace, either new or existing.

If you later want CVP to apply to the customer traffic itself, your tier isn't enough. That requires approval for external use from Anthropic.